**Decision guide: missing or inconsistent material in the legal-clinic setup interview**

A professor running the `cold-start-interview` skill of the legal-clinic plugin (anthropics/claude-for-legal) may lack some documents or give conflicting answers. The skill tells Claude how to handle each case.

**No handbook or intake form was uploaded.** At the close of the practice-area templates part, Claude offers to draft a starter handbook and intake form built on the captured supervision style, practice areas and jurisdiction, editable and shareable with next semester's cohort.

**A frequently drafted document has no template.** Part 5 asks for the 3-5 documents students draft most often per practice area. Existing templates are ingested, and missing ones are noted as templates to build. Anything left off the list gets a generic first pass from `/draft`.

**Two answers conflict.** In the re-read of every answer before the profile is written, Claude surfaces both and asks which governs. An example is choosing "formal review queue" while describing review as "lighter-touch, through case rounds."

**A name, court reference or date changed.** Claude confirms the final value.

**Something was skipped.** For practice areas without templates, unpopulated flag triggers or a handbook promised but not uploaded, Claude offers to complete the gap now rather than leave it for `--redo`.

**Fewer than 10 materials were shared in total.** A `> LIMITED DATA` note is placed at the top of CLAUDE.md, under the written-on date. Skills still operate, but `/ramp` teaches commands without clinic-specific procedures, `/draft` relies on state defaults instead of local formatting, and `/client-letter` uses generic templates. The note recommends this command once more exemplars are collected:

```
/legal-clinic:cold-start-interview --redo
```